Two thread webhooks, `session.thread_created` and `session.thread_terminated`, mark the start and end of threads in multiagent Claude Managed Agents sessions. `session.thread_created` fires when the coordinator opens a new subagent thread, and also when the session's advisor is being consulted. `session.thread_terminated` fires when a child thread completes its work or when the thread is archived. It is limited to child threads. The primary thread never reports its end this way; that moment surfaces as `session.status_terminated`.